A university's admissions office already pays for its use of a meeting-minutes app through the university's Claude organization. The library then signs up, the app's developer creates a separate record for it, and the library's administrator selects the same organization on the approval page. The approval doesn't go through.

This is Linked billing, in beta on the Claude API, applying its one-to-one rule. Within one app, a customer's Claude organization can link to only one user profile, the record in the developer's organization that stands for a customer. When the selected organization is already linked to another of the developer's profiles, the approval is refused with `user_profile_already_linked`. Here the organization is tied to the admissions profile. Since the two departments share one Claude organization, the fitting mapping is one profile for both. Separate profiles suit departments that each have their own organization.